After selecting **Accept** on Microsoft's consent screen, Gareth lands on a page showing an error. He is the Global Administrator at a publishing house, approving Claude's access without a Claude account, and he is about to tell the editors that it failed.

The address bar answers the question, not the page body. When a Microsoft 365 connector app is approved through an admin consent link, the approval succeeded if the address of the page Microsoft sends him to contains `admin_consent=True` and has no `error` parameter. That holds even when the page itself shows an error.

Gareth checks the address after each of the connector's two apps, M365 MCP Client for Claude and M365 MCP Server for Claude. Once both are approved, he tells the Claude Owner that people can connect.